Hana's comments on her test outputs are scattered across sticky notes and a chat thread. She is refining instructions that let an agent analyze spreadsheets for a small retailer, and she keeps losing track of which comment belongs to which test.

The Agent Skills eval workflow has a place for these notes. Human review feedback is recorded per test case and saved in the workspace, the directory that holds eval results alongside the skill directory. One way is a `feedback.json` file next to the eval directories, mapping each eval name to a comment:

```json
{
  "eval-top-months-chart": "The chart is missing axis labels and the months are in alphabetical order instead of chronological.",
  "eval-clean-missing-emails": ""
}
```

The empty string carries meaning. Empty feedback says the output looked fine, so that test case passed Hana's review.